MCP tunnels on Claude Platform serve apps and agents that you build with the Messages API or Claude Managed Agents. A tunnel lets those apps and agents use a Model Context Protocol (MCP) server inside your private network. The feature is in research preview on Claude Platform, and you have to request access before you can use it.